**Briefing: Gamma as an Anthropic customer**

*What the company is.* Gamma makes an AI-powered presentation platform. Three co-founders, Jon Noronha, Grant Lee and James Fox, started it in 2020 with the aim of helping to invent a new way for people to share ideas. They began by trying to improve the traditional presentation format, and although that early work was fruitful, it didn't feel compelling enough.

*The headline result.* Gamma went viral after launching in March 2023, and the team grew concerned about quality and costs as it scaled. According to Anthropic's customer story, Claude helped Gamma lower costs while raising user satisfaction by 30% and free-to-paid conversions, meaning free users who become paying ones, by 20%.

*Scale and reliance on Claude.* When the customer story was written, Claude powered well over half of Gamma's AI features. The company had a 16-person team supporting 17 million users.

*What came next.* Websites were Gamma's next act. The team had recently released a feature, powered by Claude, with which people use AI to create and publish a website on their chosen domain. Gamma had also recently raised a Series A funding round led by Accel Partners, and the customer story describes the company as well-positioned to succeed given that round, a strong user base and a compelling vision.